A construction firm's Python report shows per-person Claude activity inside one project. It converts every empty value to zero, and the result claims that nobody on the project has used a single skill.

That conclusion comes from the conversion. In the Claude Enterprise Analytics API, per-product metric objects such as `chat_metrics` group a record's numbers by product, and an individual field inside one can be `null`. A `null` field means that the value is not available, which is different from a count of zero.

This report hits a known case: when user activity is filtered by project, `distinct_skills_used_count` in `chat_metrics` is `null`. The developer should preserve the empty value, display it as "not available", and leave it out of averages. The Claude Enterprise Analytics API reference shows which fields can be `null`, so the data types can be set to match.